**Q: The Zoom Plugin has an AGENTS.md file. That's the Claude plugin manifest, right?**

No, those are two separate files. In the Zoom Plugin (partner-built/zoom-plugin in the anthropics/knowledge-work-plugins repository), the Claude plugin manifest is `.claude-plugin/plugin.json`. The `AGENTS.md` file has a different job: it describes itself as a "Cross-platform discovery file for agent tools that look for `AGENTS.md`." An agent tool that checks for a file with that name finds a summary of what the plugin provides, a list of its primary entry skills, the layout of the directory and short usage notes for Claude Code and for other agent ecosystems.